**The `plugins` field of the `reloadPlugins()` response (TypeScript Agent SDK)**

`plugins` lists each loaded plugin in the response that the TypeScript Agent SDK's `reloadPlugins()` returns.

```typescript
plugins: {
  name: string;
  path: string;
  source?: string;
  version?: string;
}[];
```

Every entry has the plugin's `name` and its install `path`. `version` repeats what the plugin's manifest declares and is omitted when the manifest declares none. The plugin's author controls that value, so validate it before trusting it.